# Code review: an `autoMode` block for Claude Code

A teammate proposes adding this to the repository's `.claude/settings.json` to steer the classifier that reviews actions in Claude Code's auto mode:

```json
{
  "permissions": {
    "allow": ["Bash(git push *)"]
  },
  "autoMode": {
    "soft_deny": ["Never run terraform apply"]
  }
}
```

**Comment 1: wrong file.** The scope of `autoMode` is user or managed settings, and `.claude/settings.json` is the project file. Put the block in `~/.claude/settings.json` or in managed settings. The object accepts four arrays of prose rules (`environment`, `allow`, `soft_deny`, `hard_deny`) and one Boolean, `classifyAllShell`.

**Comment 2: missing `"$defaults"`.** An array without that literal string can replace the classifier's built-in rules instead of extending them. Every array you set needs it.

**Comment 3: the push rule can bypass review.** `classifyAllShell` defaults to `false`. In that state auto mode disables only certain allow rules capable of running arbitrary code, among them tool-wide ones like `Bash(*)` and interpreter or shell-wrapper prefixes like `Bash(python *)`. A rule such as `Bash(git push *)` stays on, so a matching command can skip the classifier, even with a destructive argument the prefix never anticipated.

The revised block, for user or managed settings:

```json
{
  "autoMode": {
    "soft_deny": ["$defaults", "Never run terraform apply"],
    "classifyAllShell": true
  }
}
```

The built-in `soft_deny` rules now remain, joined by a `terraform apply` rule that an explicit user request can override. With `classifyAllShell` at `true`, Bash and PowerShell rules in `permissions.allow` are off while the classifier reviews commands. Confirm that the team runs Claude Code v2.1.193 or later for that key, and note that it works differently in a Code Mode session.